**What happens when several rules, or none, fit an employee**

In Anthropic's Python reference server for the Claude in Office `/bootstrap` endpoint, order settles conflicts: if more than one rule could apply to a caller, the earliest match is used. A caller who matches nothing higher up falls through to the default, the last entry, recognizable by its empty `when: {}`. Both behaviors belong to the `RULES` table, which administrators edit in `config.py`.